Sandbox code may still be calling the Claude API with your own organization's key after the migration out of a `limited` cloud sandbox is complete. An agent's tool settings, approvals, and budget do not apply to calls that sandbox code makes with such a credential. In the Claude Managed Agents beta, this leftover is addressed in its own follow-up task: relocate those calls so they no longer come from the sandbox, then delete the keys. The keys in question are those of the session's organization, the one running the session.